Idle resources on Modal can be billed, so Anthropic's claude-cookbooks repository includes a way to clean up after deploying its research agent there. The cleanup covers both the sandboxes, which are stopped, and the volume, which is removed. A single script in the Modal hosting directory, `teardown.py`, handles both jobs:

```bash
python hosting/modal/teardown.py
```